A type check against `anthropic.Stream` returns `False` for message streams in v1 of the Anthropic Python SDK. In `0.x`, a compatibility shim kept it passing with a `DeprecationWarning`, and v1 removed that shim. Checking `Stream` remains right for a raw stream from `create(stream=True)`. For the object that `client.messages.stream()` yields, test against the concrete class, `MessageStream`.

```python
# Before (0.x)
from anthropic import Stream
isinstance(obj, Stream)

# After (v1)
from anthropic.lib.streaming import MessageStream
isinstance(obj, MessageStream)
```